**Q: Hi! New to the TRES Finance plugin for Claude Code. How should I phrase things so Claude starts pulling my wallet data?**

Ordinary wording is enough. The plugin's tres-data-collection-commit skill, which triggers on-chain data collection (a "Commit") in Tres Finance, is meant to trigger on requests that mention "commit", "collect", "data collection", "pull data", "fetch on-chain data", "sync wallets" or "refresh balances". It is also meant to trigger when you have just finished uploading wallets and are ready to bring in their on-chain data. Among the example phrases the skill lists are "Run the commit", "Pull balances for everything" and "Sync my wallets".